A market-research firm's agent stack is assembled from several container definition files and runs under a name the team chose itself. The developer updating it wants every command to act on the whole stack.

For a Docker Compose upgrade of self-hosted Claude Managed Agents, two environment variables handle this in the terminal where Compose commands run. If the stack uses extra Compose files, list every file in `COMPOSE_FILE`. The list must include the base `docker-compose.yml` and any `docker-compose.override.yml`, along with the extras. A stack that adds `docker-compose.egress.yml` would use:

```bash
export COMPOSE_FILE=docker-compose.yml:docker-compose.egress.yml
```

If the stack has a custom project name, export that name as `COMPOSE_PROJECT_NAME`. Each variable is conditional: the first applies to stacks with extra files, and the second to stacks with a custom name. The research firm's setup calls for both.